Tide and sediment modeling for a harbor-dredging planner runs on an external MCP server as MCP Tasks, which are calls allowed to outlast the usual MCP tool time limit. The team read that open work can continue after a spending cap, so they expect these jobs to finish regardless.

MCP Tasks have a stricter rule. In Claude Managed Agents with async tools (beta, header `managed-agents-2026-04-01`), if a session reaches its budget cap and MCP Tasks are the only calls running on a thread, the server cancels them and ends the scripts that made them. It also closes any other open calls of those scripts, including a call that waits on the developer, such as an unapproved survey-boat booking.

The planner should set the session budget high enough to cover the whole modeling run.